An intern at an auction house has pasted the body of a Python worker script without its top lines. The script is meant to let the house's agent look up lot reserves, and he is guessing which modules the missing names come from.

A Python SDK worker that serves custom tools (tools your own code runs) in a Claude Managed Agents (beta) self-hosted sandbox draws on three modules:

```python
from anthropic import AsyncAnthropic, beta_async_tool
from anthropic.lib.environments import EnvironmentWorker
from anthropic.lib.tools.agent_toolset import beta_agent_toolset_20260401
```

The top-level `anthropic` package supplies `AsyncAnthropic`, the client handed to the worker, and `beta_async_tool`, the decorator for the async tool function. `EnvironmentWorker`, which takes the tools through its `tools` factory, comes from `anthropic.lib.environments`. The built-in toolset, `beta_agent_toolset_20260401`, comes from `anthropic.lib.tools.agent_toolset`. From the standard library, add `asyncio` to start the script and `os` to read environment variables.